A policy owner at a manufacturer dreads getting back a document rewritten top to bottom when only one requirement changed. He wants to see exactly what moved and why.

The policy-redraft skill of Anthropic's `regulatory-legal` plugin, in the anthropics/claude-for-legal repository, holds Claude to a smallest-possible-edit rule. Claude is to strike a word before a sentence, a sentence before a paragraph, and a paragraph before a section. It touches only the sections affected by the gap, meaning the shortfall being fixed, and does not restyle the policy.

Removed wording appears as `~~struck text~~` and new wording as **inserted text**. Every change carries an inline comment explaining why it was made, so he can review each edit together with its reason.